A head of engineering at a large insurer has several teams using an AI coding tool. She wants to know how other big organizations went from a few developers trying it to a whole delivery process built around it, with the company still in charge of where it runs and who controls it.

Anthropic's on-demand webinar "From Claude Code to an AI-native SDLC" covers that progression. SDLC means software development lifecycle. In the session, Anthropic's Applied AI team shares the path it follows with enterprise engineering organizations. The path starts at first use of Claude Code and ends at an AI-native process running in the organization's own environment, under its own controls. The featured speakers are Louis Claxton, Forward Deployed Engineer at Anthropic, and Reshmi Krishna, Applied AI Leader at Anthropic.